While registering the AWS account for a museum audio-guide service, a developer sees three things that look broken. The page sits still for minutes, a setup link from his email lands on an account warning, and an error flashes by as he signs in.

All three are known behaviours of Claude Platform on AWS account setup. Sign-up lasts a few minutes, and while AWS provisions the account the page displays a static **Sign-up in progress** banner that has no progress bar. He should stay on the page. If the setup link leads to **Signed in as a different account**, clicking **Log out and continue** reauthenticates him with the email address he entered. The "Not found" message can show up briefly during the sign-in redirect, and he can dismiss it.